**Why the last result understates what the agent wrote**

Marguerite builds a language-tutoring chat in TypeScript, where one long-running call handles several student turns. To learn how many tokens the tutor generated, she saves the output figure from the final result, and it reflects only the last exchange.

In the Claude Agent SDK, each result's `usage` covers the main agent loop for that result's turn only, and a `query()` call can emit several results. Streaming input mode emits one per user turn, and in single message input mode, background work can add another. The fix is to sum across every result. With `let resultOutputTokens = 0` declared before the message loop:

```typescript
if (message.type === "result") {
  resultOutputTokens += message.usage.output_tokens;
}
```

This total excludes subagents, which `modelUsage` includes. Some error results also report less: on `error_max_budget_usd`, `usage` omits the response that crossed the budget, and after a session crash the fields may be zeroed.